A backend developer, who is also her company's Console Admin, has a Claude API problem that she cannot solve from her own logs. Questions about the Claude API or Console go through the support messenger inside the Console.

She logs in to her Console account, clicks her initials or name in the lower left corner, and selects "Get help" from the menu. The messenger opens in the lower right corner of the Console. There she can search help resources or chat with Fin, Anthropic's AI support bot: she clicks "Send us a message," then "Accept," selects her issue from the options, and adds details when prompted.

Fin passes the inquiry to the human Product Support team when it needs additional investigation or their input. Their reply arrives in the same conversation and by email.